The research unit at a public library system needs different Claude models than it has now, and Theo, an organization owner in Claude for Government, was about to edit its members one at a time. They already share a directory group synced through SCIM provisioning.

He can map that group to a seat tier, the named level of access that determines Claude models and usage limits. On the **Group mappings** page he chooses the group and the tier and clicks **Add**. The group's members move to that tier, existing users included, though an existing member keeps their current tier or stays **Unassigned** if the mapped tier is full.

Each group can be mapped to at most one tier. If the unit later needs a different one, Theo clicks **Remove** on the mapping and adds a new one.